Considerations for choosing Claude over other LLMs (large language models) for support chat come to three in Anthropic's customer support agent guide. One is a priority on natural, nuanced, context-aware conversation. Another is frequent complex and open-ended queries, which Claude can handle without scripted responses or extensive programming of permutations of user utterances. The third is scalable multilingual support: Claude can converse in over 200 languages without separate chatbots or extensive translation processes for each language.